Before a long overnight run that reconciles ticket sales, a concert venue's developer would like to check the saved OAuth login for the box-office MCP server. At present the only signal is the agent failing partway through, and nobody notices until morning.

Claude Managed Agents (beta) provides an operation for this check. When the login is stored as an MCP OAuth credential in a vault, the store of secrets that Anthropic manages for the developer, McpOauthValidate validates it. The request is a `POST` to the credential's own path with the `/mcp_oauth_validate` suffix:

```
POST /v1/vaults/{vault_id}/credentials/{credential_id}/mcp_oauth_validate
anthropic-version: 2026-10-21
anthropic-beta: managed-agents-2026-04-01
x-api-key: <key>
```

The venue's scheduler can send this request ahead of the run. The operation is meant for MCP OAuth credentials, one of three kinds that a vault holds; the others are static bearer tokens and `environment_variable` credentials.